Copying values from an old config file, a developer on a wedding-planning assistant reaches two open questions: where token renewals should be sent, and how the app identifies itself when asking. She figures a wrong guess can be edited later.

For the address, it can't. With an `mcp_oauth` vault credential in Claude Managed Agents (beta), Anthropic sends every refresh request to `refresh.token_endpoint`, and that field is fixed once the credential is created. It must be the token endpoint of the OAuth flow that issued the refresh token, so she checks the value before creating anything.

The second question is answered by `refresh.token_endpoint_auth.type`:

- `none` for a public client
- `client_secret_basic` for HTTP Basic authentication with the client secret
- `client_secret_post` for the client secret in the POST body

```python
token_endpoint_auth = {
    "type": "client_secret_post",
    "client_secret": "abc123...",
}
```